Zero data retention (ZDR) is not available, under the standard Covered Model policy, in workspaces, Claude Enterprise organizations, or third-party platforms (for example Azure Subscriptions) where Covered Models can be accessed. Covered Models are Claude models Anthropic designates for additional safeguards, and they carry 30-day minimum retention by default. Customers eligible for ZDR can keep using prior Claude models under their existing settings and agreements. One exception exists for a limited time: eligible customers receive the option to use ZDR with Claude Fable 5.2, Fable 5.1, and Fable 5 for their own internal business applications, as a transition to Enterprise Frontier Safeguards.